**Q:** Okay, so my tool is defined and I'm ready to try the Go tool runner. How do I hand it the user's opening question? Can I drop a string into `Messages`?

**A:** A bare string won't fit, because `Messages` holds a `[]anthropic.BetaMessageParam`. The tool runner in the Anthropic Go SDK is a beta feature and works with Beta-namespace types, whose names carry `Beta`. Wrap the text in a block, then wrap the block in a user message:

```go
anthropic.BetaMessageNewParams{
    Model:     "claude-opus-5-6",
    MaxTokens: 16000,
    Messages: []anthropic.BetaMessageParam{
        anthropic.NewBetaUserMessage(anthropic.NewBetaTextBlock("What's the weather in Paris?")),
    },
}
```

`anthropic.NewBetaTextBlock` builds the content, and `anthropic.NewBetaUserMessage` makes it a user turn for Claude. This whole value becomes the `BetaMessageNewParams` field of the `anthropic.BetaToolRunnerParams` that you pass to `client.Beta.Messages.NewToolRunner`.